Teams that deployed the Claude Enterprise MCP tunnel stack with `kubectl apply` handle certificate upkeep themselves. They chose the expiry dates of the server certificate and of its certificate authority (CA), so they renew the first and replace the second on their own schedule, and the daily renewal check is not part of their routine. This follows from the option that every such install uses, called **Your own server certificate**.